**I'm new to Google Cloud and setting up the BigQuery connector for Claude Desktop. It wants me to pick Internal or External. Which one, and does it matter?**

That choice belongs to the OAuth consent screen. A project that lacks one needs it configured before you create the OAuth client that Claude Desktop, on third-party inference, uses for Google's MCP servers. You'll find it in the Google Cloud Console at **APIs & Services → OAuth consent screen**.

Pick **Internal** if everyone who will connect is in your Google Workspace organization. **External** carries extra work: for as long as the app is in testing, every user has to be added as a test user. Anyone you leave off that list has their sign-in blocked by Google.